The column naming convention of the instrument-data-to-allotrope skill, in Anthropic's Bio-Research plugin, is snake_case with descriptive suffixes. It applies when hierarchical ASM JSON is flattened to CSV. Hyphens in ASM field names turn into underscores, a `.value` field takes the suffix `_value` unless the meaning is obvious enough to omit it, and a `.unit` field takes `_unit`.

| ASM Field | Flat Column |
|---|---|
| `viable-cell-density` | `viable_cell_density` |
| `.value` | `_value` (or omit if obvious) |
| `.unit` | `_unit` |